**When Claude Code runs `rm` without a prompt but asks about other commands**

A user may notice Claude Code changing files, creating directories with `mkdir`, moving them with `mv` or deleting with `rm`, all without requesting approval, yet pausing for permission on other commands. That pattern belongs to the permission mode called Accept edits. Anyone selecting it is allowing common filesystem commands, deletion included, to proceed unprompted along with file edits.